**Design Note: Keeping Undecided MCP Annotation Features Out of Our Assumptions**

*Context.* Our team builds a Model Context Protocol (MCP) client and reads the four existing tool annotations: `readOnlyHint`, `destructiveHint`, `idempotentHint` and `openWorldHint`. A teammate proposed planning around a much larger set of hints that would drive our user confirmation prompts.

*Findings.* The MCP Tool Annotations Interest Group, whose initial charter is dated 2026-04-20, lists both parts of that plan as unresolved. On size, it has not settled the level of granularity and still weighs a small number of well-defined hints against a richer vocabulary that can be extended. On confirmation prompts, the way annotations relate to human-in-the-loop, security and trust requirements is also an open question. A related draft, SEP-1913 (Trust and Sensitivity Annotations), spans the interests of this group and the Security Interest Group.

*Decision.* We design around the four current hints and treat a larger vocabulary as a possibility only. The Interest Group's output is advisory, and binding changes come through the SEP process.

*Follow-up.* One engineer will read "Tool Annotations as Risk Vocabulary", the MCP blog post that sets out the motivation behind the group's work (https://blog.modelcontextprotocol.io/posts/2026-03-16-tool-annotations/), and will watch the group's repository, the experimental GitHub repo `modelcontextprotocol/experimental-ext-tool-annotations`. We will offer our confirmation flow as a client-author use case.